**Reusing internal planning for recruitment and outreach**

Potential participants want to know what a program offers, whether they are eligible, what the benefits are and how to apply. Employers and funders, like participants, have questions about structure, expectations, costs and outcomes. Once Claude has produced a program design toolkit in Excel, a follow-up prompt can turn that content into a one-page overview for applicants and an FAQ for all three audiences. These are the toolkit's external-facing program materials.